Shared voice recordings, meaning the audio that Claude users on iOS and Android opt to give Anthropic, are used to evaluate and improve voice mode and dictation. One example is checking how accurately Claude understands what a person says. Anthropic doesn't use the recordings to recreate a user's voice or to recognize who the user is from their voice. Sharing is offered on Free, Pro, Max, and Ultra plans.